`claude-opus-4-7` entered the Anthropic Ruby SDK in version 1.35.0 on 2026-04-16, and `claude-opus-4-8` followed in version 1.44.0 on 2026-05-28. Version 1.47.0 added two models at once on 2026-06-09: `claude-mythos-5` and `claude-fable-5`. Support for `claude-sonnet-5` came in version 1.52.0 on 2026-06-30, and `claude-opus-5` was added in version 1.59.0 on 2026-07-24.